If you want Claude in Slack to use web search or the tools connected to your personal Claude account, talk to it in a direct message or the AI assistant panel, since those surfaces carry your own enabled capabilities. Tagging @Claude in a channel does not draw on your account: there Claude takes the organization's identity and relies on the channel's admin-configured tools and access. This split is part of Claude Tag, available in beta to Team and Enterprise plans.